A trailing slash, the protocol and the port number all count when a callback address is matched in Zoom User Authorization OAuth. The partner-built Zoom plugin's OAuth flows guide, in Anthropic's knowledge-work-plugins repository, flags this among its warnings with the words "Redirect URI must match exactly". The value concerned is the `redirect_uri` parameter, which the app sends in the authorization redirect and again in the token request.